Nadia inherits a Python service whose dependencies were pinned long ago. She is adding human approval for the agent's actions by copying working code from a newer project, and she wonders whether the older dependency needs anything extra.

It depends on the version of the Python Claude Agent SDK. Before 0.2.140, an application that uses the `can_use_tool` approval callback must also register a `PreToolUse` hook that returns `{"continue_": True}`. The hook's job is to keep the input stream open for the callback. The key is spelled `continue_`, with a trailing underscore.

```python
options = ClaudeAgentOptions(
    # Before SDK 0.2.140, also register a PreToolUse hook that returns
    # {"continue_": True} to keep the input stream open for can_use_tool
    can_use_tool=can_use_tool,
)
```

Here `can_use_tool` is Nadia's async approval function. She checks the pinned version first: if it is below 0.2.140 she adds the hook, and from 0.2.140 on this extra hook isn't required.